# Retired, deprecated and partly removed: three kinds of model change on the Claude API

Late November 2026 brought three different kinds of change to older Claude models, and each calls for a different response.

**Retirement** means a model stops answering. Claude Sonnet 4.5 was retired on the Claude API on November 30, 2026. Every request there to `claude-sonnet-4-5-20250929` or `claude-sonnet-4-5` returns an error, and Anthropic recommended Claude Sonnet 5.5 as the upgrade.

**Deprecation** announces a coming retirement. On November 23, 2026, Anthropic deprecated Claude Opus 4.5 (`claude-opus-4-5-20251101` and `claude-opus-4-5`), scheduled its Claude API retirement for January 22, 2027, and recommended Claude Opus 5.5. For both Claude Sonnet 4.5 and Claude Opus 4.5, the Model deprecations page shows which dates apply on other platforms.

**Feature removal** takes away one option and leaves the model in service. Fast mode, requested with `speed: "fast"`, was removed for Claude Opus 4.8 on November 30, 2026. A request with this combination fails:

```json
{"model": "claude-opus-4-8", "speed": "fast"}
```

Dropping `speed` keeps a developer on Claude Opus 4.8, while moving to Claude Opus 5.5 keeps fast mode. Where fast mode requests can fall back to Claude Opus 4.8, that model's fallback entry should be checked too.

The removal also reached Claude Managed Agents. Each agent that set `speed: "fast"` on Claude Opus 4.8 needed an update. To remain on that model, the update sends a `model` object that omits `speed` and restates every setting worth keeping. The result is a new agent version, and putting it to use takes the same changes that a model retirement requires.